To state who a piece of tool output is meant for, what priority it has, or when it was modified, a Model Context Protocol (MCP) server following version 2026-07-28 can attach metadata to the content item. Attaching it is optional and works for text, images, audio, resource links and embedded resources alike. Resources and prompts carry this metadata in the same shape, under keys such as `audience`, `priority` and `lastModified` (for instance `"2025-05-03T14:30:00Z"`) inside a property called `annotations`.

```json
{
  "type": "image",
  "data": "base64-encoded-data",
  "mimeType": "image/png",
  "annotations": { "audience": ["user"], "priority": 0.9 }
}
```